`source` is a read-only attribute on each item of the `anthropic_rbac_roles` data source in the Anthropic Terraform provider. It says whether an RBAC (role-based access control) Role is built-in or custom, using two nested attributes, `built_in` and `custom`. The provider's documentation adds a warning: "More values of `type` may be added, so do not treat every role that is not `built_in` as `custom`."

```hcl
data "anthropic_rbac_roles" "all" {}

output "role_sources" {
  value = { for r in data.anthropic_rbac_roles.all.items : r.id => r.source }
}
```